Everyone on the team has seen the screenshot: their Claude-powered astronomy club newsletter tool mixed up two planets in one eval case. A proposal is circulating to rebuild the whole prompt around planetary facts and paste the bad paragraph in as a warning.

Overgeneralizing from a single case is the most common way to lower the score in eval hill-climbing, the loop of editing a Claude app and re-scoring it on a fixed eval. The size of a change should follow how many cases show the failing behavior, and how vivid one failure is has no bearing on it.

So the team counts the train cases with the same kind of slip and scales the edit to that count. The proposed change cites the traces that motivate it. Whatever enters the prompt describes the behavior to correct, without copying in the content of the failed cases.